**Reference: tools of the Bubble MCP**

The Bubble MCP (beta) is how Claude builds on Bubble, a visual builder for web and native mobile apps. With it, Claude can create an app in a user's Bubble account or connect to an existing one, then build the screens and logic the user describes. Bubble's entry in the Claude marketplace lists the MCP's tools by name. The groups below sort those names by the part of an app they refer to.

*Apps and their interface.* For the app itself, the tools include `create_app`, `check_app_name` and `create_branch`. For what appears on screen there are `create_element` and `create_mobile_view`. Visual styling is covered by `create_color_token`, `create_font_token` and `assign_style`.

*Data.* Four tools concern the app's data: `create_data_type`, `create_field`, `create_option` and `bulk_create_things`.

*Logic.* The names that refer to app behavior are `create_event`, `create_action`, `create_conditional`, `create_custom_state`, `create_global_expression` and `change_workflow_item_type`.

*API connections.* Two tools, `create_api_call` and `create_api_collection`, relate to outside APIs.

*Checking and applying changes.* The listed tools also include `check_app_issues`, `check_node_issues`, `apply_changes` and `acknowledge_undo_recovery`.

Most of these names begin with `create_`. The ones that do not are `check_app_name`, `check_app_issues`, `check_node_issues`, `assign_style`, `bulk_create_things`, `change_workflow_item_type`, `apply_changes` and `acknowledge_undo_recovery`.